Claude Fable 5.1's thinking blocks have a short list of outside readers: Claude Mythos 5.1, Claude Fable 5.2 and Claude Mythos 5.2. Any other Claude model that receives them in a conversation drops them. This binding of thinking blocks to the producing model arrived with `claude-fable-5-1` as one of its breaking changes from Claude Fable 5.